A mobile app for chemistry students calls the Claude API through a thin backend. The developer wants a declined question to be tried on a different model, but would rather not have the backend make a second call.

Server-side fallback fits this goal. A refusal is the response returned, with `stop_reason` set to `refusal`, when a safety classifier declines a request. With server-side fallback, the Claude API itself retries the refused request on another model inside one request. Switching models helps because each has its own safeguards, and another can usually answer.

Two trade-offs come with it: server-side fallback is in beta, and the developer can name only permitted models as the fallback. The alternatives are client-side fallback, also in beta, where each retry is another request, and a hand-written retry for custom logic.